The skills repository at https://github.com/anthropics/skills is where Anthropic publishes open-source Agent Skills, in addition to its pre-built document Skills. One entry there is the Claude API skill. It gives Claude current API reference material, SDK documentation and best practices spanning eight programming languages. You can install it from the repository, and Claude Code already comes with it bundled.